**I want `claude --cloud` to use our self-hosted pool by default, so I was going to commit the `ccpool_` ID to the repo's settings. Will Claude Code pick it up?**

Not from there. The setting you want is `remote.defaultEnvironmentId`, which picks the default cloud environment for `claude --cloud`. In general the key can go in any Claude Code settings file: user, project, local or managed.

Self-hosted IDs are the exception. An ID that starts with `ccpool_` is read only from three places: user settings (`~/.claude/settings.json`), managed settings deployed by your organization, and the `--settings` flag. Claude Code won't read such an ID from the project's `.claude/settings.json` or from `.claude/settings.local.json`.